A PHP developer on a dental-supply storefront is translating a colleague's Python agent definition and is unsure what to put in each entry that names a piece of packaged expertise.

In Claude Managed Agents (beta, header `managed-agents-2026-04-01`), each entry of an agent's `skills` array identifies one skill with two fields. `type` is `anthropic` for pre-built skills or `custom` for skills authored in the workspace. `skill_id` is the short name for an Anthropic skill, or the `skill_*` ID returned at creation for a custom one. The Python original shows both:

```python
skills=[
    {"type": "anthropic", "skill_id": "xlsx"},
    {"type": "custom", "skill_id": "skill_01AbCdEfGhIjKlMnOpQrStUv"},
]
```

Spelling varies by SDK. PHP uses `skillID`, Java uses `skillId`, and C# and Go use `SkillID`. In C# and Go the type field is `Type` and the array is `Skills`.